# A session nobody reopened resumes after a managed configuration change

An administrator who changes the managed configuration for Claude Desktop can cause work in an SSH remote session to resume without the user opening it. If the app can't rejoin the Claude Code engine on the host, it can swap in a new engine, including in the middle of a turn. The interrupted turn can then be continued even though the user had quit the app and doesn't reopen that session. Continuing in this case requires Claude Desktop 5.11492.0 or later.